The config file for a fishing-gear wholesaler's rollout tool says `team: "Warehouse leads"`. The developer wants a stock-count plugin in Claude opened to that team, and needs to know how the platform refers to a team.

The Plugins API for Claude Enterprise handles this through installation settings, which determine who can use an organization-owned plugin, for the whole organization or for one group. Installation settings identify a group by an ID that begins with `rbac_group_`. The group endpoints of user management supply those IDs.

The tool therefore works in two steps. It first gets the team's `rbac_group_` ID from the user management group endpoints. It then uses that ID when setting the group's installation setting:

```
POST /v1/organizations/plugins/{plugin_id}/installation_settings/{target}
```

The call needs an Enterprise Admin API key, and it accepts the `write:plugins` scope. A `DELETE` on the same path removes the setting.